The Regulatory Legal plugin for Claude includes six skills and one scheduled agent. The skills are `cold-start-interview`, `comments`, `customize`, `gap-surfacer`, `gaps` and `matter-workspace`. The agent is `reg-change-monitor`, which checks regulatory feeds and posts a filtered digest. All seven components appear under "What's included" on the plugin's page in the Claude marketplace on claude.com.